**Q: I put `otlp_resource_attributes` in our manifest, but our spans show no custom labels. Everyone signs in with a Claude account. Is this a bug?**

It is expected behavior. The Claude for M365 add-in ignores `otlp_resource_attributes`, the key that adds custom labels to the OpenTelemetry resource of its spans and log records, when users sign in with a Claude account. In that case the add-in takes its collector settings from the Claude admin console or, for members who sign in through the Enterprise Admin Console, from that console.

Where the key does apply, as in a direct-provider deployment on Amazon Bedrock, Google Cloud Vertex AI, Microsoft Foundry, or an LLM gateway, three channels can deliver it: a manifest, ID token claims, or a bootstrap endpoint.